**What could cut off my existing MCP servers when I allow the Claude Enterprise MCP tunnel proxy to reach a new authorization server?**

Watch two lists that lose their defaults once you fill them.

`upstream.allowed_ips` sets the address ranges that routes may use, by default the RFC 1918 private ranges. If the authorization server is outside them, add the narrowest range that covers it. Your list replaces the default, so include your other servers' ranges too.

`networkPolicy.egress.mcpServers` is a top-level Helm chart value that matters when the chart's egress policy is on, and it also needs the authorization server. Its first entry ends the default rule that allows all pods in the release's namespace. If the list is empty today, add your other servers in the same edit.